How does a team let one principal upload files on Claude Platform on AWS while refusing another? It finds the IAM action mapped to the route, here `CreateFile` for `POST /v1/files`, and allows or denies that action in an AWS IAM policy. For common access patterns there are managed policies, such as `AnthropicInferenceAccess`, `AnthropicReadOnlyAccess`, `AnthropicSelfHostedEnvironmentAccess` and `AnthropicLimitedAccess`. All of the platform's actions sit under one service prefix, `aws-external-anthropic`.